Remote assist is the Zoom Cobrowse SDK feature that lets the agent scroll the customer's page, and scrolling is the only type supported. The zoom-cobrowse-sdk skill in the partner-built Zoom plugin (anthropics/knowledge-work-plugins) configures it in the `remoteAssist` setting: `enable` turns it on, `enableCustomerConsent: true` means the customer must approve, and `requireStopConfirmation` governs confirmation when stopping.

```javascript
const settings = {
  remoteAssist: {
    enable: true,
    enableCustomerConsent: true,        // Customer must approve
    remoteAssistTypes: ['scroll_page'], // Only scroll supported
    requireStopConfirmation: false      // Confirmation when stopping
  }
};
```